**The Cube MCP server's tools, compared by name**

The Cube Software listing in the Claude marketplace shows 24 tools for the Cube MCP (Model Context Protocol) server, which connects Claude to a customer's financial data in Cube. Sorted by the verb that begins each name, they fall into three groups.

| Group | Count | Tools |
|---|---|---|
| Listing | 5 | `list_companies`, `list_connections`, `list_dashboards`, `list_planning_tables`, `list_tags` |
| Retrieval | 10 | `get_change_history`, `get_chart_of_accounts`, `get_dashboard`, `get_dimension_children`, `get_drilldown_data`, `get_financial_slice_of_data`, `get_formula_syntax`, `get_planning_table_data`, `get_planning_table_schema_options`, `get_widget_settings_schema` |
| Creation and action | 9 | `create_dashboard`, `create_dimension`, `create_formula`, `create_planning_table`, `create_tag`, `create_task`, `create_workflow`, `duplicate_scenario`, `initiate_import` |

Retrieval is the largest group, and all ten of its names begin with `get_`. Seven of the nine creation and action tools begin with `create_`, and the two exceptions are `duplicate_scenario` and `initiate_import`.

Several objects recur across the groups. Dashboards appear in all three, as `list_dashboards`, `get_dashboard` and `create_dashboard`. Planning tables are named in four tools: `list_planning_tables`, `get_planning_table_data`, `get_planning_table_schema_options` and `create_planning_table`. Tags have a listing tool and a creation tool, `list_tags` and `create_tag`. Formulas pair `get_formula_syntax` with `create_formula`, while dimensions pair `get_dimension_children` with `create_dimension`. Tasks and workflows each appear once, in `create_task` and `create_workflow`.